One backup model without async tool support is enough to sink a Claude Messages API request that uses async tools. The repair happens model by model: each unsupported backup is either replaced with a model that supports async tools or removed. When removal would empty the list, omit the field altogether. The field in question is `fallbacks`, and the 400 error it causes contains `uses async tools, which that model does not support`.